Why would only some translation requests from a subtitle-generation tool leave Claude spans in the tracing dashboard, while others leave nothing? The team recently told its OpenTelemetry sampler to keep fewer traces, and that explains it. The Claude API takes each request's trace context from the W3C `traceparent` header, which carries a sampled flag. If that flag is off, the API skips the span for the request and also every span beneath it. The Anthropic SDK writes the header through the application's propagator and sets the flag according to the application's sampler. A trace that the subtitle tool's sampler drops therefore gets no Claude API spans either. To see API spans for more requests, change the sampler so that those requests go out with the sampled flag on.